A fantasy football adviser on Claude Haiku 4.5 (`claude-haiku-4-5-20251001`) looks up player stats with a tool. Its developer rebuilds each assistant message by hand, copying only the tool call before sending back the result. The follow-up responses succeed, yet they contain no reasoning, and the error log is empty.

The app uses extended thinking, the fixed-budget setting configured with `budget_tokens`, where Claude's reasoning arrives in a thinking block. When the assistant turn in progress doesn't start with a thinking block, the Claude API serves the request with thinking off and returns no error.

Two things cause this. One is code that drops the block during a tool loop, as happened here. The other is a request that ends with a prefill, meaning assistant text written by the developer. The fix is to send the assistant turn back whole, starting with its thinking block.